**How to Spread AI Exploration Through a Company, Following Epic's Approach**

These steps draw on what Seth Hain, SVP of R&D at the healthcare technology company Epic, told Anthropic about AI adoption inside Epic.

1. **Put leaders in the tools daily.** Hain said finding time for exploration starts with leaders spending time with AI tools every day. That familiarity gives them a sense of where things are developing, which they then use to extend exploration time to employees.

2. **Set aside a block for hands-on use.** Epic holds a Friday afternoon meeting with many of its development leads. It gave one entire meeting, four hours, to having them experience AI themselves. The aim was an "aha moment" and, beyond those hours, a foundation for leadership to keep iterating.

3. **Give everyone access.** Hain attributed the natural spread of AI at Epic to letting all staff explore it. Wide access also meant everyone witnessed the pace pick up: over the last five or six years, he said, moments of surprise at AI's abilities arrived faster and faster, with core models and agentic tooling (the layer above the models) both improving.

4. **Let learning pass between neighbors.** Pockets of learning often started with an individual and reached teammates next. Epic is an in-person company, and Hain pointed to break-room and hallway exchanges, and to the momentum of showing a colleague something built over the weekend.

5. **Make usage visible.** Epic built internal tools that let people see who was using AI and for what, so others could adopt it quickly and try more.

6. **Look for openness to adapting.** Hain named this as the skill that matters most as the technology evolves. He also valued immersion in real care: a medical record's path from the emergency department to the back office to a patient's follow-ups at home involves over a hundred handoffs between individuals.